**Create session**, on the Claude Console Sessions page (`platform.claude.com/sessions`), begins the test of a tunnel in the MCP tunnels quickstart for Claude Platform (research preview). In the **Agent** dropdown, select **Create new agent**, name the agent and keep the prefilled model. Add the tunnel under **MCP servers** by clicking **MCP server** and selecting it. Then select an environment. A warning may say at this point that the chosen environment blocks MCP servers.